**An older write-up I found shows a failed Claude Code install ending with nothing but "Killed". My failure printed a whole explanation with an exit code. Are these different problems?**

They can be the same problem reported by different versions. Before Claude Code v2.1.200, the macOS/Linux install script gave no explanation when the `claude install` step was terminated, and it exited with only the shell's bare `Killed` line. From v2.1.200 on, the script reports the termination itself with `Installation was killed before it could finish` and the exit code.

On Linux with exit code 137, the newer output also says the system probably ran out of memory and that installing needs roughly 512MB free. A bare `Killed` on Linux usually had that same cause, the kernel's out-of-memory killer.